A community theatre holds script readings online, and the volunteer who built its React page, Ingrid, wants a side list showing who is present and whose camera is on, kept current as people come and go.

In `@zoom/videosdk-react`, the hook for this is `useSessionUsers()`. The Zoom plugin's React Hooks reference says it provides real-time access to all session participants with reference stability. It returns an array of Participant objects, with fields that include `userId`, `displayName` and `bVideoOn`.

```tsx
const participants = useSessionUsers();

participants.map(p => (
  <div key={p.userId}>
    {p.displayName} - {p.bVideoOn ? 'Video On' : 'Video Off'}
  </div>
));
```

Ingrid uses `userId` as the React key for each row, prints `displayName` as the actor's name, and reads `bVideoOn` to label the camera as on or off.